A garden center's back office produces a yearly plant-care handbook with Claude. Large requests kept failing, so the developer split the handbook into small pieces and glued the replies together. All the job really needs is one long, finished reply.

The failure came from `create()` in the Claude API Rust SDK: when `max_tokens` is above 21,333 and the default timeout is in effect, it fails before sending. Streaming avoids that, and streaming doesn't oblige the program to read events one at a time. Add `accumulate()` so the stream builds the final message, then await `final_message()` straight away:

```rust
let params = params.max_tokens(64000);
let stream = client.messages().create_stream(params).accumulate().await?;
let message = stream.final_message().await?;
```

No event loop appears, and `message` is the complete response. The SDK doesn't retry a stream after it starts, so a mid-stream failure comes back to the job.